**The Spend limit bar and `rate_limits.spend_limit`**

The **Spend limit** bar appears in Claude Code's `/usage` view for a developer who has a spend cap on a Claude apps gateway. It shows the percentage of the cap used and when the cap resets. Claude Code also passes the cap to the developer's status line script as a `rate_limits.spend_limit` object in the script's input. These displays need Claude Code v2.1.251 or later on the developer's machine, while the gateway server needs only v2.1.225 or later.